**The proxy's server certificate and a new MCP tunnel route**

The proxy's server certificate in a Claude Enterprise MCP tunnel has to cover the hostname of a newly added OAuth authorization server route, such as `auth.abc123.tunnel.anthropic.com` for a route named `auth`. A wildcard certificate, such as the one from the setup component, already covers the new hostname. With any other kind, renew the server certificate with one that also covers it.